# Code review: a host's handling of MCP-served Agent Skills

A pull request adds support for SEP-2640 (MCP Skills Extension, created 2026-04-23) to a host application. Four behaviors need changes.

**1. A generic read marks the skill as loaded.** The host's general resource-reading tool flags a skill active whenever the URI ends in `SKILL.md`. Hosts MUST NOT count such a read as a load, and the same holds for a resource browser or a user inspecting the server. The read approves nothing, opens no window of acting on the skill, and gives no standing to its supporting files. The host SHOULD return the bytes like any other resource. If the intent is to load the skill, send the read through the skill-loading path.

**2. Relative links resolve from the scheme root.** For a link to `references/GUIDE.md` inside `skill://acme/billing/refunds/SKILL.md`, the base must be the directory that contains `SKILL.md`, just as on a filesystem. The correct result is `skill://acme/billing/refunds/references/GUIDE.md`.

**3. Nested skills inherit the outer base.** When one skill sits inside another, the patch keeps using the outer directory. Every `SKILL.md` resolves its links against its own directory, whichever way the client arrived at the file.

**4. Directory reads are sent unconditionally.** The patch issues this request to every server:

```json
{
  "jsonrpc": "2.0",
  "id": 7,
  "method": "resources/directory/read",
  "params": { "uri": "skill://pdf-processing/templates" }
}
```

Clients MUST NOT call this method unless the server declared `directoryRead: true` in its `io.modelcontextprotocol/skills` extension settings. The boolean defaults to `false`, so a missing value means the call is off limits.